A moving company's estimate bot was told on turn four that this customer's conversation can't be held by the server. Should turn five try again? In the hand-written Python pattern for message threads, a beta feature of Claude's Messages API, it should not. Once `threaded` becomes `False`, for example after `thread_unsupported_request`, nothing sets it back for that conversation.

Each remaining turn is a full request:

```python
reply = client.beta.messages.create(
    model="claude-opus-5-6", max_tokens=16000,
    cache_control={"type": "ephemeral"},
    system=SYSTEM,
    messages=history + new_messages,
)
```

Two arguments have disappeared: `thread`, and the `betas` list that held `message-threads-2026-08-12`. The method is still `client.beta.messages.create`. Because the server holds nothing for this customer, the system prompt `SYSTEM` and the bot's own transcript `history` accompany `new_messages` on every call. Threads change neither pricing nor rate limits; what the bot loses is the smaller requests.